The third SemVer (Semantic Versioning) exception in the Anthropic Python SDK concerns how many people a change is expected to reach. When a backward-incompatible change isn't expected to impact the vast majority of users in practice, it may go out as a minor version of the `anthropic` package. The other two exceptions cover type-only changes and internals that are not intended or documented for external use.